Code that filters Claude Tag rule events for the word "block" in the `action` field matches nothing, even when block entries were added or changed. The Activity Feed's events `ccr_agent_proxy_rule_created` and `ccr_agent_proxy_rule_updated` use a different word for that kind of domain entry: `deny`. Allow entries cause no such mismatch, since their value is `allow`. An entry that requires approval has its own value, `require_approval`. Note that the Claude Tag API is still in beta and is for Claude Enterprise organizations alone.